**Do I have to ask Anthropic for an access report on our bucket and key?** *We just finished setting up Enterprise Frontier Safeguards and I assumed only Anthropic could tell us who reaches them.*

You can check this yourself. With Enterprise Frontier Safeguards (EFS, in beta on Claude Platform), your own logs show who reaches your Amazon S3 bucket and your customer-managed key. For the bucket, look at `AssumeRole` calls in AWS CloudTrail **Event history** in `us-east-2`. They should come from the Anthropic AWS account that your setup file named. For the key, read its audit log, where every call outside your team should come from the identity that the setup page for your key's service names. If another caller appears in either log, contact your Anthropic account team.